The BambooHR connection to Claude acts as the person who set it up. The Claude marketplace listing states: "Every request runs as the BambooHR user who connected and operates under that account's access." This covers all requests Claude makes through the connection, whether it is looking up an employee, approving time off, running a report, or updating a goal.